# Questions and answers: choosing, referencing and searching tools in the Claude Messages API

**How is the model told whether to use the tools in a request?**
`ToolChoice` is the type that sets how the model should use the provided tools. `ToolChoiceAuto` lets the model decide by itself, `ToolChoiceAny` has it use any available tool, `ToolChoiceTool` points it at a specific tool, and `ToolChoiceNone` means not using tools at all.

**What does a block that refers to a tool by name look like?**
It is a `ToolReferenceBlock`, which has two fields. The tool name below is illustrative.

```json
{"type": "tool_reference", "tool_name": "get_forecast"}
```

**Which names are valid in `tool_name`?**
Any string that matches `^[a-zA-Z0-9_-]{1,256}$`. The minimum length is 1 and the maximum is 256, and a space or a period makes the name invalid, because only letters, digits, underscores and hyphens are allowed.

**Which error-detail objects cover tool references and tool names?**
`ToolReferenceUnresolvedErrorDetails` has `error_code: "tool_reference_unresolved"`. `ToolNameConflictErrorDetails` has `error_code: "tool_name_conflict"`.

**What error codes can a tool search result hold?**
The enumeration `ToolSearchToolResultErrorCode` defines four: `"invalid_tool_input"`, `"unavailable"`, `"too_many_requests"` and `"execution_time_exceeded"`. These strings are separate from the two `error_code` values in the previous answer, which belong to objects of their own.